Someone who looks for a way to pay through Shopify's wallet in Claude, Cowork, or Claude Code won't find one for now. Paying for approved purchases with that wallet requires a Pro or Max plan, being in the US, and using the research preview called Claude Duet. Under those conditions the user can connect Shop Pay, and Claude Duet is the single place where that connection exists.